A command-line tool used at a genealogy website prints a banner naming the Claude organization it is working against. The name comes from a hand-edited config file, which goes stale whenever someone swaps credentials. The Admin API can supply it directly: `/v1/organizations/me` returns the organization that the calling credential belongs to. In the Python SDK, the call is `client.organization.retrieve()`.

```python
client = anthropic.Anthropic()

organization = client.organization.retrieve()

print(f"Working in {organization.name} ({organization.id})")
```

The response carries three fields, `id`, `type` and `name`:

```json
{
  "id": "12345678-1234-5678-1234-567812345678",
  "type": "organization",
  "name": "Organization Name"
}
```

No organization ID is passed in, since the credential determines the answer. The endpoint works with an `org:admin` access token or an Admin API key, and it applies to Claude Enterprise organizations as well as Claude Console ones.